# Files In and Files Out of a Claude Managed Agents Session

A session in Claude Managed Agents is one running agent instance inside an environment, with its own sandbox. Files move into and out of that sandbox through Anthropic's Files API.

Uploads go to `POST /v1/files`, and Managed Agents uses them for inputs and for rubric files. The Files API has left beta, so the `files-api-2025-04-14` header is no longer required. Older clients that keep sending the header continue to work, but they get the older response shapes.

An uploaded file reaches a session through an entry in the session's `resources[]` list:

```
{type:"file", file_id, mount_path}
```

The file appears under `/mnt/session/uploads/` and is read-only there. A single session can hold up to 500 files.

Retrieving what the agent produced takes two calls, one to list and one to download:

```
/v1/files?scope_id=<session_id>
/v1/files/:id/content
```

The listing call carries the one remaining header requirement. Filtering by `scope_id` still needs `anthropic-beta: managed-agents-2026-04-01`, even though the rest of the Files API needs no beta header.

Uploaded files and produced files also have different lifetimes. A file you uploaded is an independent resource: you can delete it whenever you like, and it remains after the session that mounted it is deleted. A file that the session generated is scoped to that session and disappears when the session is deleted. An output that needs to outlast its session therefore has to be downloaded before the session is removed.